# Questions about the gaps that openshell-policy admits

The `openshell-policy` reference in anthropics/claude-quickstarts proves that each NVIDIA OpenShell sandbox for a Claude Managed Agents session stays inside a signed ceiling, the most network access that kind of agent may hold. Its threat model also states where the controls stop or lag.

**Can an agent send data out through a host it is allowed to reach?**
Yes. Nothing in the design prevents it, and no proof does.

**What if the agent escapes the workload container?**
The design has nothing to hold it. That boundary belongs to OpenShell and Docker.

**Can an old signed ceiling be put back?**
Nothing stops it, and the design lists this as an open point.

**Is the kill switch instant?**
No. Against an agent that fights it, the network rules go first, and a sandbox the agent has put in Error is deleted. About eight seconds pass before the empty policy takes effect.

**What happens when someone with the gateway certificate approves a rule by hand?**
The rule is live until the session's next work item, when `verify-sandbox`, which proves the policy the gateway reports for the sandbox, catches it.

**Can a session creator switch on web tools or MCP servers for one session?**
`admit` reads the resolved agent and refuses. A change made after the work item was admitted goes uncaught until the next work item.

**Does the Discover phase, where proposals are on, contain prompt injection?**
Only the ceiling does. An agent following injected instructions can request every ceiling rule and receive it. Neither `grow` nor the "used it" test in `promote` counts as a control, because the agent chooses what it uses. A person reads the resulting diff before other sessions get any of it.